`label_id` identifies each Microsoft Purview label that a file frame lists in `labels` when its `sensitivity_labels.type` is `found`. File frames are the per-upload messages of the beta file checks in Claude Enterprise Inference hooks, and `labels` holds at most 16 entries. The rule on the AI security server compares every `label_id` against the GUIDs of the labels it blocks and returns a deny on a match. Because a file names only the label that was applied to it, the blocked GUIDs have to include each sublabel as well.